**I gave Claude its own account in our issue tracker and pasted the key into Claude Tag. How do I prove the connection works?**

Start a new Slack thread and ask Claude Tag what the channel can reach:

```text
@Claude what can you access from this channel?
```

Next, request something small that a read-only account can handle:

```text
@Claude pull the five most recent issues from our issue tracker and post them here
```

For a data warehouse, ask for one table's row count. With a support tool, ask for the newest open tickets, and with a document store, have Claude find a file by name.

Three things must hold to pass: the first reply lists the tools you connected, the second returns data, and the request shows up in that tool's audit log under Claude's account.